**Allow self-hosted environments** is the setting that switches on self-hosted environments for Claude Code. It sits on the **Cloud environments** admin page at claude.ai/admin-settings/cloud-environments, and the person who turns it on must be an Owner. The feature it unlocks lets Claude Code cloud sessions execute on hosts that you operate yourself, through a process called the runner. Self-hosted environments are in public beta, and they are offered on the Team and Enterprise plans.